**Recovering a Claude Code plugin whose path can't be found**

A plugin synced from claude.ai that Claude Code can't locate is recovered by restarting Claude Code and then running `/reload-plugins`. Where you supplied the plugin's path yourself when starting the session, the path is the thing to fix. Both situations produce the same Claude Code message, `Plugin path not found: <path>`, in which `<path>` stands for the location that wasn't found.